`limit` is the parameter to set explicitly when listing data from the Claude Enterprise Spend Limits API or the Usage and Cost Analytics API. Both APIs split results into pages and link them with an opaque cursor, a marker whose contents the client does not interpret. A complete view of the organization requires going through every page.

```python
client = anthropic.Anthropic()

increase_requests = client.beta.organization.spend_limits.increase_requests.list(
    status=["pending"], limit=100
)

for increase_request in increase_requests:
    print(f"{increase_request.id}: {increase_request.status}")
```

This Python SDK call lists pending spend limit increase requests with `limit=100`.